Sixty-eight labeled insurance tickets for retrieval and another 68 for evaluation make up the data behind the Claude Cookbook's ticket classifier. The tickets are synthetic: Claude 3 Opus produced them, along with their labels and the problem definition. The first group lives in `./data/train.tsv` and supplies the similar examples that retrieval-augmented generation (RAG) adds to a prompt. The second group lives in `./data/test.tsv` and measures how each classification approach performs. Both files belong to the guide "Classification with Claude", published May 19, 2024.